The vendor-agreement-review skill in Anthropic's claude-for-legal repository places a gate before redlines (proposed contract edits) go to a counterparty. Claude is told to read `## Who's using this` in the practice profile at `~/.claude/plugins/config/claude-for-legal/commercial-legal/CLAUDE.md`. If the Role is Non-lawyer, it must warn that sending redlines is a legal act, because the counterparty will treat every edit as the negotiating position, and ask whether an attorney has reviewed them. Claude is not to proceed past the gate without an explicit yes.